Someone may edit an organization's IP allowlist between a script's read and its write, leaving the script with an outdated `ip_ranges_version`, the string that identifies one state of the list. If the script's request would alter the stored list, the Claude Admin API (beta) saves none of it. The script should fetch the current list, redo its edit there and resubmit. This conflict is reported as status 409.